**How do I add just `acme/web` to the repos Claude can write to in a Claude Tag Bundle? Python SDK.**

Send the whole write access list, `repositories`, with the new entry included, since an update replaces any list that you send. Suppose the list currently holds `acme-labs/*` and `acme/api`. With the Claude Tag API (beta, Claude Enterprise organizations only):

```python
client = anthropic.Anthropic()

result = client.beta.organization.claude_tag.bundles.repositories.update(
    "capp_011CZkZjLP1cWxj5EtMmdgbq",
    repositories=["acme-labs/*", "acme/api", "acme/web"],
)

for repository in result.repositories:
    print(repository)
```

Sending only `["acme/web"]` would drop the other two entries. The response carries both lists: `repositories` with the new entry, and `read_only_repositories`, which is unchanged because the request didn't include it.